**Q: I run sales enablement. How does Brand Voice decide how much to trust the value propositions it pulls together?**

Value propositions belong to the Messaging Framework section of the guidelines that the Brand Voice plugin generates, and the Tribe AI plugin for Claude Cowork scores that section by comparing what is written with what is said. High confidence requires value propositions that are documented in official materials and also used consistently in sales conversations. Having only one half earns Medium: documented but not observed in practice, or observed in practice but not documented. Messaging extracted from a single pitch deck or a single call is rated Low.